Giving Claude full access to virtual machines was one coding-agent team's response to a lesson about trust. The team had repeatedly wanted to constrain the model and add guardrails before concluding that "Claude performs better with more freedom, not less." That judgment, about an unnamed Claude version, belongs to Mukund Jha, CEO of Emergent, who told Anthropic's case study that trusting Claude was the bigger challenge.